Real-Time Media Streams appears among the common use cases of `zoom-general`, the cross-product reference skill of the partner-built Zoom plugin in Anthropic's knowledge-work-plugins repository. The use case gives access to live Zoom audio, video and transcripts via WebSocket. Building it takes two of the plugin's skills, `zoom-rtms` and `zoom-webhooks`, and neither one is marked optional.